# Code review: a tool list for a Claude Code subagent

A colleague drafted the names for a subagent's tool list. A subagent is what Claude Code's `Agent` tool spawns: a helper that handles a task in its own context window. This one runs with `isolation: worktree`. The proposed names were:

```text
ReadFile
Shell
Edit
ExitWorktree
```

**Comment 1: use the exact names.** Claude Code's tool names are the exact strings used in subagent tool lists, permission rules and hook matchers. The tool that reads file contents is `Read`, and the one that executes shell commands is `Bash`.

**Comment 2: drop `ExitWorktree`.** That tool exits a worktree session, keeps or removes the worktree, and goes back to the original directory. It isn't available to subagents that already run in their own working directory, and `isolation: worktree` is such a case. Where the tool is available, Manual mode on v2.1.327 or later makes it ask before removing a worktree with unpushed commits or files that `git status` lists.

**Comment 3: expect prompts from `Read`.** In Manual mode it asks before reading most files outside your working directories.

**Comment 4: the list is one control among three.** Permission rules in your settings and hooks also determine which tools Claude can use and when it asks first.

**Comment 5: `Agent` has a second use.** With agent teams enabled, an `Agent` call that carries a `name` can launch a teammate instead of a subagent.

The revised names:

```text
Read
Bash
Edit
```